**Sending a document and a question in one call**

Marisol runs IT for a small museum and is scripting a helper that answers one question about one document, with evidence. She wonders whether the document needs its own message.

It does not. With Claude API citations, the document block and the question can share one user message, document first. The Claude Cookbook citations notebook does this with the Anthropic Python SDK and sets `MODEL` to `claude-sonnet-5-5`:

```python
import os
import anthropic

client = anthropic.Anthropic(api_key=os.environ.get("ANTHROPIC_API_KEY"))
MODEL = "claude-sonnet-5-5"

document = {
    "type": "document",
    "source": {"type": "text", "media_type": "text/plain", "data": "The museum closes at 5 pm."},
    "title": "Visitor Guide",
    "citations": {"enabled": True},
}
QUESTION = "When does the museum close?"

response = client.messages.create(
    model=MODEL,
    max_tokens=2048,
    messages=[{"role": "user", "content": [document, {"type": "text", "text": QUESTION}]}],
)
```

The `content` list holds two items: the document with citations enabled, then a text block carrying Marisol's question.